Only two of six workspaces at a karaoke playlist service should touch the company's encryption key in any way. The developer listed their compartment IDs in the key policy, then saw that the statement for reading the key's details still names the whole account with a wildcard.

In a policy for customer-managed encryption keys (CMEK) on Claude Platform on AWS, the compartment ID list under `StringEquals` limits encryption and decryption. To restrict every call, `kms:DescribeKey` included, he replaces the `aws:SourceArn` value with a JSON array of full workspace ARNs, in both statements for `aws-external-anthropic.amazonaws.com`:

```json
"ArnLike": {
  "aws:SourceArn": [
    "arn:aws:aws-external-anthropic:<REGION>:<AWS_ACCOUNT_ID>:workspace/<WORKSPACE_ID_1>",
    "arn:aws:aws-external-anthropic:<REGION>:<AWS_ACCOUNT_ID>:workspace/<WORKSPACE_ID_2>"
  ]
}
```

The array has to include every workspace the key is already attached to. Once both statements carry it, the `StringEquals` entry is optional, so he can keep or remove it.